**Which two events bookend a workflow run, and what's in them?**

In Claude Managed Agents (beta), a run of an agent-written workflow opens with `workflow_run.created`. It supplies the `wrun_` ID, the run's `name` and `description`, and `phases`, whose entries have a `wrph_` ID, a name, and a description that can be `null`:

```json
{
  "type": "workflow_run.created",
  "id": "sevt_01abc...",
  "workflow_run_id": "wrun_01J8XkN5uT3vHpLqRfWdY2",
  "name": "Find change-of-control clauses",
  "description": "Reads each contract and lists those that have the clause.",
  "phases": [
    {
      "id": "wrph_01Kd3a1f3",
      "name": "Read the contracts",
      "description": "Reads each contract for the clause."
    },
    { "id": "wrph_01Kd3b7c9", "name": "Reconcile the findings", "description": null }
  ],
  "processed_at": "2026-10-09T14:01:45Z"
}
```

The run's last event is `workflow_run.status_ended`, whose `result` reports how it ended:

```json
{
  "type": "workflow_run.status_ended",
  "id": "sevt_01ghi...",
  "workflow_run_id": "wrun_01J8XkN5uT3vHpLqRfWdY2",
  "result": { "type": "completed" },
  "processed_at": "2026-10-09T14:09:12Z"
}
```

Match the two by `workflow_run_id`.